To learn how many artifacts an organization created on a particular day, such as September 1, 2026, send an HTTP GET request with `date=2026-09-01` in the query string. The value names a UTC day in YYYY-MM-DD form, 2026-01-01 or later; if the day is too recent, the error names the latest available one. The URL to call is `https://api.anthropic.com/v1/organizations/analytics/artifacts`, which the Claude API calls Get Artifact Activity. The API key used must carry the `read:analytics` scope.